**When a previewed event never arrives on Amazon Bedrock**

An error or an interrupt can cut a model request short during a Claude Managed Agents (beta) session thread on Amazon Bedrock. A client that turned on previews with `event_deltas[]` on the Stream Session Thread Events endpoint will then have deltas with no final event to follow them, since none is produced. Waiting only for the final event leaves that preview open; the event that closes it is the request's terminal `span.model_request_end`.